`ant auth logout --all` removes every profile and credential from the `ant` CLI. After an interactive `org:admin` session on Anthropic's Admin API, it is the cleanup step for a machine with no other profile to switch to. Otherwise, use `ant profile activate` on the profile that was active before the login, or on another one if none or `admin` was marked. Either way, unset the token first, and afterwards restore `ANTHROPIC_BASE_URL` if it had been set, or close the shell. Until then, calls bypass that proxy or gateway.

```bash
unset ANTHROPIC_AUTH_TOKEN
env -u ANTHROPIC_BASE_URL ant auth logout --all
```